The request body looks flawless, yet a wedding-seating planner gets a 400 error from the Claude API each time it calls `claude-opus-5-6`. The same call succeeded on Claude Sonnet 5.6. The company's account has a zero data retention (ZDR) arrangement.

The cause can sit outside the request. Claude Opus 5.6 is a Covered Model, and it requires 30-day data retention unless the organization is eligible to use it with ZDR. On the Claude API, a request that doesn't meet this requirement returns a 400 error.

Migrating teams meet this as a breaking change because the models they start from aren't Covered Models: Claude Opus 4.1, 4.5, 4.6, 4.7, 4.8, 5 and 5.5, and Claude Sonnet 5, 5.5 and 5.6. The planner's developer should confirm whether the organization's ZDR arrangement covers Claude Opus 5.6 before debugging the code further.